The Anthropic C# SDK, distributed as the `Anthropic` package on NuGet, generally follows SemVer (Semantic Versioning 2.0.0) conventions when it numbers its releases. The word "generally" marks an exception: certain backward-incompatible changes may ship in a minor version instead of a major one. Two kinds of change fall under that exception, namely changes to technically public library internals that aren't intended or documented for external use, and changes not expected to impact the vast majority of users in practice.